How often and how long are separate questions when you rein in an advisor model on the Claude Messages API. The beta advisor tool lets the executor model request guidance without any call limit by default, and each reply may run to the advisor model's own output cap. To shorten replies, set a per-call value of 1024 or more in the tool's `max_tokens`. To reduce consultations in a turn, set `max_uses`, keeping in mind that resuming with a resumption token makes that count apply to each request.